**Q: My Mac desktop app has no server behind it, and I'd been told Claude can only be reached through one. Still true?**

Not for native Apple apps. App Attest is the Claude API authentication method that lets a macOS or iOS app call Claude straight from the device. Using it involves registering your app, which the page "App Attest for iOS and macOS apps" explains.

App Attest gives the app a short-lived access token for one workspace in your organization, so you have no key to create, copy, or rotate. Its reach is Messages and token counting in that one workspace. The advice about going through your own back end does hold for web apps that run in a browser.